Students using a language-tutoring app notice that replies start more slowly as a lesson goes on. The app calls the Claude API with the full lesson history every turn, so each upload is larger than the last, and the API handles all of it again before the model starts.

A message thread fits this symptom. With a thread, set through the request's `thread` field, each call after the conversation's first sends only its new messages. What improves is time to first token (TTFT), the wait before output begins, as the client sees it.

The benefit applies to every call after the opening one, which in a long lesson means nearly all of them. The first call has no earlier history to leave out, so its wait stays the same. The number of seconds saved depends on the workload and the network, so the developer times real lessons.